`AskUserQuestion` is the Claude Agent SDK tool that Claude calls to ask the user clarifying questions, and an application receives those calls through its `canUseTool` callback (`can_use_tool` in Python). The tool has a limitation involving subagents: it is not currently available in subagents spawned via the Agent tool. A subagent started that way has no `AskUserQuestion` call to make.